Looking through her Orla transactions with Claude, a translator with clients abroad notices that a client's IBAN shows up as only four digits, even inside a note where she had typed it in full. She suspects the data is broken.

Nothing is broken. The Orla connector for Claude masks requisites, meaning card numbers, IBANs and wallet addresses, by default. They come back as a short tail like 4417, both in the field and inside free text, which explains her shortened note. Orla's stated reason is that everything an agent reads is passed to a model somebody else runs. If the translator is the owner and wants the complete number visible, she can turn full detail on for one grant. On that screen, Orla tells the owner exactly what doing so means.